To see from a terminal which Slack workspaces an organization owns and has set up for Claude Tag, send a GET request to the path `/v1/organizations/claude_tag/slack_workspaces` on `https://api.anthropic.com` with three headers:

```bash
curl https://api.anthropic.com/v1/organizations/claude_tag/slack_workspaces \
    -H 'anthropic-version: 2026-10-21' \
    -H 'anthropic-beta: experimental-claude-tag-2026-10-21' \
    -H "Authorization: Bearer $ANTHROPIC_API_KEY"
```

The headers carry the API version, the beta name and the API key. This command is the example request for the Claude API's beta List Slack Workspaces method.